**Comparison: the two `tunnel_id` fields and the two ID prefixes in `anthropic_beta_tunnel_certificates`**

The public beta Anthropic Terraform provider offers `anthropic_beta_tunnel_certificates`, a data source that takes a tunnel and returns the certificates registered against it in a read-only attribute list called `items`. The name `tunnel_id` occurs twice in its schema, once on the way in and once on the way out.

| | Top-level `tunnel_id` | `tunnel_id` inside `items` |
|---|---|---|
| Status | Required, and the only required argument | Read-only |
| Type | String | String |
| Meaning | ID of the tunnel whose certificates are listed | ID of the tunnel that the certificate is registered against |

The configuration supplies the first of these:

```hcl
data "anthropic_beta_tunnel_certificates" "example" {
  tunnel_id = "tnl_..."
}
```

The second is returned as one of six read-only string attributes on every entry. The other five are `id`, `fingerprint`, `created_at`, `expires_at` and `archived_at`.

Prefixes distinguish the two kinds of identifier that the schema uses. A tunnel ID has the form `tnl_...`, and a certificate's unique identifier, found in an entry's `id`, starts with `tcrt_`.

| Identifier | Prefix | Where it appears |
|---|---|---|
| Tunnel ID | `tnl_` | The required `tunnel_id` argument and each entry's `tunnel_id` |
| Certificate ID | `tcrt_` | Each entry's `id` |

A value beginning with `tcrt_` names a certificate, so it is not what the required `tunnel_id` argument asks for.